**Q: Does the bring-your-own-bucket setting in the Claude API's beta Google data controls follow the same disabled/enabled pattern as the encryption key one?**

Yes. The customer-owned storage control, `BetaGoogleManagedStorageControl`, is either `BetaGoogleManagedStorageDisabled` or `BetaGoogleManagedStorageEnabled`, and the `type` field tells you which one you have. Setting the `storage` control uses `BetaGoogleManagedStorageControlParams`, also discriminated by `type`, which is either `BetaGoogleManagedStorageDisabledParams` or `BetaGoogleManagedStorageEnabledParams`.

The customer-managed encryption key control, `cmek`, likewise has a disabled and an enabled variant, each with a params counterpart. Both controls belong to the beta data controls that manage a user profile's keys and buckets for Claude on Google Cloud's Agent Platform.